**Q: What exactly do I add to a Claude Managed Agents config to turn on dynamic workflows? Is the one field all it takes?**

There are three pieces. Dynamic workflows, the Claude Managed Agents feature for jobs that use more than one agent, are enabled in the agent config like this:

```
multiagent: {type: "multiagent_20261001", workflows: {type: "enabled"}}
```

Second, add a line to the system prompt saying which kinds of tasks call for a workflow run, for example tasks that repeat the same step across many items.

Third, give the session a budget, since every agent in a run uses tokens. A budget's amount is in cents, so "500" is $5. For simple jobs, or when the agent's cost has to stay down, leave dynamic workflows off.